Choosing a parser by extension can go wrong with Claude Enterprise files from the Compliance API. A download named as a Word document may consist of extracted text while its name, `mime_type`, and `Content-Type` header all still point to Word. Inspecting the bytes that came back is the way to identify the format. For size and checksum, remember which object is measured: the content claude.ai stored, rather than the upload, is what `size_bytes` and `md5` describe.